**In-house here. Will material-contract-schedule ask me which matter I'm working on?**

With the default in-house setting it is not meant to. The material-contract-schedule skill in Anthropic's corporate-legal plugin tells Claude to check `## Matter workspaces` in the practice-level CLAUDE.md. If `Enabled` is `✗`, which is the default for in-house users, the skill uses practice-level context and the matter machinery stays invisible.

If matter workspaces are enabled and no matter is active, Claude is instructed to ask: "Which matter is this for? Run `/corporate-legal:matter-workspace switch <slug>` or say `practice-level`." You then either switch to a matter by its slug or answer `practice-level`.